**A tool that just wants to return a list**

Rafael writes a weather tool for a Model Context Protocol (MCP) server. The natural result is a plain list of forecasts, but he has been wrapping it in a dummy object. He also flattens his "city or coordinates" input by hand and repeats the same location definition in several places.

The 2026-07-28 revision of the MCP specification loosened these limits (SEP-2106). `inputSchema` and `outputSchema`, which describe a tool's arguments and its output, may use any JSON Schema 2020-12 keywords. `structuredContent`, the structured output itself, may be any JSON value, so Rafael can return his array directly.

The extra freedom came with conditions. The revision added requirements for resolving `$ref` references and resource bounds for composition keywords, the keywords that combine several schemas. Rafael checks his shared location definition and his either-or input against those rules before shipping.